Henrik, a policy analyst, has a job with many stages: sort a messy folder of files, analyze the data in them, and produce a research brief. He would also like to work on it from his phone, and he wonders whether his company's plan permits that.

Claude Cowork is the tool meant for complex, multi-step tasks like his. Research briefs, document creation, file organization and data analysis are what it is best for.

Where he can use it depends on the plan. Claude Cowork runs on desktop. It also runs on web and mobile on Pro and Max plans. On Team plans, web and mobile are in beta. On Enterprise plans, web and mobile are in beta and available only where an admin has enabled it. Henrik's company is on Enterprise, so phone access depends on his admin turning it on.